A header followed by two bullets can be described as three pairs, each holding a string and a number:

```python
content = [
    ("Section Header", 0),
    ("First bullet point", 1),
    ("Second bullet point", 1),
]
```

The number in each `(text, level)` tuple is a paragraph level, where 0 means a header and 1 means a bullet. This convention for structuring body text on a slide is the one written into the SKILL.md template that Anthropic's ppt-template-creator skill, in the financial-analysis plugin of anthropics/financial-services, produces for company PowerPoint templates.